The Passport & ID Photo plugin, listed in the Claude marketplace, applies several changes when it turns a photo from a MegaScenes library into a passport or ID photo. It puts in a plain background, which is either white or light grey. It also crops the image and sizes it to the chosen passport or ID format, with the result at 300 dpi.